**We're on Claude Team and I'd like everyone in the company to get the same skill. I assumed each person has to upload it separately. Is that the only way?**

It isn't. Claude has organization-provisioned skills, which an Owner on a Team or Enterprise plan deploys across the whole organization. If you aren't an Owner, ask one to deploy the skill.

For skills to work on these plans, **Cloud code execution and file creation** and the switch for plugins and skills must be on for the organization, under **Policy** in **Organization settings**. A skill that your organization requires or manages can't be removed from your skills list.